**Q: Can I use the same index into the Y, U and V buffers when converting a Zoom Video SDK frame to RGB?**

No, two different indexes are needed. In the YUV420-to-RGB example from the Zoom plugin for Claude, part of Anthropic's knowledge-work-plugins repository, the Y sample for pixel (x, y) sits at `y * width + x`. The U and V samples share a second index, `(y / 2) * (width / 2) + (x / 2)`, which halves the row, the column and the width. The example computes both inside nested loops that run `y` over the frame's height and `x` over its width:

```cpp
int yIndex = y * width + x;
int uvIndex = (y / 2) * (width / 2) + (x / 2);

int Y = (unsigned char)yBuffer[yIndex];
int U = (unsigned char)uBuffer[uvIndex];
int V = (unsigned char)vBuffer[uvIndex];
```